`cocounsel-legal:deep-research`, the Westlaw Deep Research skill in the CoCounsel Legal plugin, marks two kinds of request as out of scope. The first is calculations, with the example "What is the last possible filing date if…?" The second is outcome predictions. Unlike most other excluded categories in the skill, which come with a suggested Westlaw or CoCounsel product, these two have no alternative product named.